**Q: Okay, so I've got a Unity project and I'd love to get Zoom video running in a scene this week. Before I dive in, what do I need to have lined up?**

Three things, according to the Unity Video SDK skill in the partner-built Zoom plugin for Claude, found in Anthropic's knowledge-work-plugins repository. You need a Unity project with the packaged `ZoomVideoSDK.unitypackage`. You also need a backend token endpoint, since the skill's implementation path begins with the backend generating a short-lived Video SDK token before Unity joins a session. Finally, your target builds need microphone and camera permissions. The skill describes those permissions as platform-specific, so they have to be in place for the platforms you build for.